Parsing an onboarding packet, applying a firm's rules grid, and writing a spreadsheet file to disk each have their own skill in one Claude marketplace plugin. The parsing skill is `kyc-doc-parse`, the rules skill is `kyc-rules`, and the spreadsheet skill is `xlsx-author`. Alongside these three skills sits a further component, `kyc-screener`. Together they make up KYC Screener, a plugin for know-your-customer (KYC) screening.